Requests like "is this AI contract okay", "vendor sent an AI addendum", "check OpenAI terms" and "review this AI agreement" are listed as cues for one particular skill, and so is a user attaching a vendor's AI terms. That skill is vendor-ai-review, part of the ai-governance-legal plugin in anthropics/claude-for-legal. A user can also call it directly by typing its command followed by the vendor's name or with the contract attached. An example invocation passes a PDF:

```
/ai-governance-legal:vendor-ai-review openai-enterprise-agreement.pdf
```